A lab assistant has two M5Stack boards plugged into a laptop, has no idea what either connection is called, and fears overwriting the wrong one. In the m5-onboard skill of the cwc-makers plugin, leaving out `--port` hands the choice to the `detect.py` script, which picks the most likely candidate. It looks for a native-USB ESP32-S3, which appears as `/dev/cu.usbmodem*` on macOS, `/dev/ttyACM*` on Linux and `COMx` on Windows, or for a CH9102/CP210x UART bridge on older boards. Bluetooth-serial ports are filtered out.

Two boards make the assistant's case different from the usual one. If multiple candidates are present, `detect.py` asks which to use. The skill gives Claude a matching instruction: when multiple devices are plugged in, it should ask which port to target and not guess.